Reports from a bike-rental startup's market research agent keep arriving with leftover TODOs and unsourced prices. The developer knows what a finished report looks like and needs a way to state it. Claude Managed Agents grades work against a rubric sent in a `user.define_outcome` event, and a text rubric can simply be a Markdown list of checkable criteria. Useful lines fix the output file and its location, require source URLs, describe the summary table, demand current prices with their origin, and ban unfinished content. In the Python SDK, the string below goes into the event as `"rubric": {"type": "text", "content": STARTER_RUBRIC}`.

```python
STARTER_RUBRIC = """# Report rubric - starter, tune the criteria
- Output is a single `report.md` in /mnt/session/outputs/
- Every claim cites a source URL
- Includes a summary table with one row per competitor
- Prices are current as of the run date and each row says where it was read from
- No placeholder text, TODOs, or empty sections remain
"""
```